MVB Bank anonymizes customer information before it is sent to the AI model. Joel Hawks, the bank's SVP of AI, Automation, and Data, put it this way in Anthropic's case study: "We take protecting our customers' data very seriously, which is why information is anonymized before it ever reaches the model." This is a safeguard on input, and it sits alongside the checks that MVB applies to the model's output.